**We had two services using fast mode, one on Claude Opus 4.6 and one on Claude Opus 4.7. Were both retirements handled the same way?**

They were handled differently, and only one was designed to fail visibly. Fast mode is requested with `speed: "fast"`.

- **`claude-opus-4-6`:** fast mode was removed on June 29, 2026. Requests with `speed: "fast"` kept succeeding, but ran at standard speed and were billed at standard rates, with no error.
- **`claude-opus-4-7`:** fast mode was deprecated on June 25, 2026, with removal scheduled for July 24, 2026. After removal, requests with `speed: "fast"` were set to return an error.

Anthropic gave the same direction in both announcements: migrate to Claude Opus 4.8 to keep using fast mode.